# Three ways to customize Claude

Claude can be customized with MCP connectors, skills, and plugins. The first supplies access, the second supplies method, and the third packages the others together.

**MCP connectors** give Claude access to a tool or data source. A connector links Claude to an external service, such as your files, your calendar, an issue tracker, or an internal API, and the link works in two directions: Claude can read from the service and can also act in it. Technically, each connector is a connection to an MCP server. The service runs that server so that Claude can reach it.

**Skills** teach Claude to do a task the way you or your team does it. A skill is a set of written instructions, and it may also include scripts and reference files. Claude loads a skill when the task it has been given calls for it.

**Plugins** are installable packages. A single plugin can hold four kinds of component:

- skills
- MCP connectors
- commands, which you run by name
- agents, to which Claude delegates parts of a task

Because a plugin gathers these into one unit, it can be installed once and shared with other people.

All three are added from the same place. In claude.ai or the Claude desktop app, open **Customize** in the sidebar (https://claude.ai/customize). Some sidebars show **Plugins** instead of **Customize**, and in that case **Plugins** is the entry to use for connectors and skills as well as plugins.